**A Python host that only claims and launches**

In the sandbox-per-session pattern of self-hosted Claude Managed Agents (beta), the host process claims each work item and starts a sandbox for it, and that sandbox owns the stop call. The Python SDK expresses this with an `async for` loop over the poller, using a client authenticated with the environment key:

```python
async def main() -> None:
    key = os.environ["ANTHROPIC_ENVIRONMENT_KEY"]
    async with AsyncAnthropic(auth_token=key) as client:
        async for work in client.beta.environments.work.poller(
            environment_id=os.environ["ANTHROPIC_ENVIRONMENT_ID"],
            environment_key=key,
            auto_stop=False,
        ):
            await launch_container(work)  # your sandbox launcher
```

The argument that leaves stopping to the sandbox is `auto_stop=False`, passed to `client.beta.environments.work.poller()`.